**`drop_block` and `error` in production code**

`drop_block` and `error` are the values of the Claude API field that enforces the preserved-thinking check on models such as Claude Fable 5.1. With `drop_block`, reasoning after an edit to earlier history is lost; with `error`, the request fails. Once production code sets the field, every request that carries it is opted into enforcement. Each conversation that the application already breaks then starts losing reasoning or failing at once. The field belongs in production only after the fixes for the application's history edits have landed.